**Which scope lets me see a Bundle credential's secret value?**

*I'm building a second Bundle for another team and hoped to copy the issue tracker credential from the first one.*

None does. The Claude Tag API (beta, Claude Enterprise organizations only) has no endpoint that returns a credential's secret, so neither `read:claude_tag` nor `write:claude_tag` will reveal it.

A Bundle is a named set of access for Claude, and its credentials for outside services are among the parts that you can change with the API. Reading a secret back isn't possible, so you'd need the value from outside the API. If the other team needs the same access, you can attach the existing Bundle to their Slack channel. Its members can then use it through Claude, so keep sensitive Bundles on private channels.